**We deploy on both Claude Platform on AWS and Claude Models on Google Cloud (Anthropic managed). What admin automation can the two share?**

Several Admin API endpoint groups exist on both:

- Workspaces: create, get, list, update and archive on `/v1/organizations/workspaces`
- Telemetry destination endpoints
- The beta Usage and Cost Analytics API: `/v1/organizations/analytics/usage` and `/v1/organizations/analytics/cost`
- External keys on `/v1/organizations/external_keys`

Connection details can't be shared. Each request goes to that platform's own base URL, which on Google Cloud is the organization-level base URL. Authentication uses the platform's credentials in place of the standard Admin API credentials such as an `sk-ant-admin...` key or an `org:admin` access token.